**Q: Context window values in the Claude org Analytics API: it's just two ranges, split at 200k, right?**

That's correct. In the beta organization Analytics API of the Claude platform, the `BetaAnalyticsContextWindow` type accepts exactly two string values:

```
BetaAnalyticsContextWindow = "0-200k" or "200k-1M"
```

The lower range is written `"0-200k"` and the upper range is written `"200k-1M"`. If your code compares against these strings, copy the spelling as shown, with a lowercase `k` in `200k` and an uppercase `M` in `1M`. The type defines no third range and no finer subdivision of either one.